Microsoft Foundry accepts user profile attribution under two conditions. First, the deployment must be hosted on Anthropic; other Foundry deployments aren't covered. Second, before any ID is sent, the organization that holds your Foundry resource has to be linked to the Claude API organization in which the profiles were created. A user profile is the record of one end customer, identified by a `uprof_` ID, and Foundry has no `/v1/user_profiles` endpoints of its own for creating one.